**Briefing for a marketing team: what Microsoft Ads Optimizer drafts and who makes it**

*The product.* Microsoft Ads Optimizer is a Claude marketplace plugin for Microsoft Advertising, also called Bing Ads. Its listing says that it audits campaigns, finds waste in search terms, and validates conversion tracking and UET, which is short for Universal Event Tracking. It also drafts improvements to PPC (pay-per-click) advertising for Search, Shopping and Performance Max.

*The developer.* Automations.app makes the plugin. The listing shows the developer tier as Verified, a label given to plugins from developers whose identity Anthropic has verified. In the marketplace, the plugin appears under the categories Marketing and APIs.

*Material for copywriters.* The `microsoft-ads-ad-copy` skill writes draft headlines and descriptions for Bing Search responsive ads. A second part of its job is landing-page review, where it looks at message match, mobile usability and conversion clarity.

*Material for account managers.* The `microsoft-ads-action-plan` skill starts from a Microsoft Ads audit and converts it into a Bing PPC optimization roadmap arranged by priority. Four elements go into that roadmap:

1. evidence
2. owners
3. proposed tests
4. check dates

A team member who needs ad text or feedback on a landing page would call on `microsoft-ads-ad-copy`. Someone who already has audit findings and needs them ranked, assigned and scheduled for review would call on `microsoft-ads-action-plan`.